**Export and import between computers in Claude for Government**

**Export and import between computers** is a Config page setting that Claude for Government added in release 2026.11.17.1. It lets members move their Claude Desktop data to another computer in a zip file. The setting is off by default, and the feature works on Claude Desktop 6.6395.0 or later.